A few thoughtful skeptics belong among the earliest users of an AI pilot, as part of a group drawn from respected scientists and regulatory specialists. Everyone in that first group of users and champions should be able to reach the project team directly. This recruiting advice comes from Anthropic's Enterprise AI Transformation Guide for Life Sciences, which places it in the first 30 days of a 90-day pilot roadmap.